To pick out advisor advice in a Claude Managed Agents (beta) session, look for an `agent.thread_message_received` event on the primary thread and read its `from_agent_name`. Lifecycle events for the consultation identify it through `agent_name` instead. Every consultation gets a thread that the platform creates and that ends itself on completion, and both fields carry that thread's reserved name, `anthropic.advisor`.